**Q: Why does the Linear × Claude Managed Agents quickstart let the agent use every tool without asking? I'd have expected confirmations on something like `bash`.**

The bridge has no approval surface, meaning no place for a person to confirm a tool call. So `agents/linear-assistant.md` sets this on the toolset:

```
permission_policy: {type: always_allow}
```

With `always_ask`, a tool call idles the session to wait for a confirmation. The idle webhook then fires, and the bridge posts whatever partial text exists to the Linear issue. If you add an approval flow, using Linear's `elicitation` activity plus `user.tool_confirmation`, the quickstart's `skill.md` says to switch the risky tools back to `always_ask`.